Some Claude models discard past reasoning at each turn boundary. During a tool loop, where the user messages are tool results, the current turn's thinking blocks remain in the context. The next user message of any other kind causes those earlier blocks to be removed. This default of retaining just the in-progress turn belongs to Claude Haiku 4.5. Wherever a platform continues to offer them, Claude Sonnet 4, Claude Opus 4, Claude Opus 4.1 and Claude Sonnet 4.5 follow it as well.